From their own shell, a developer at a community radio station can read the private key file without trouble. The proxy container for the station's playlist agent can't, and it stops with this message:

```
open /data/tls.key: permission denied
```

The proxy is a component of an MCP tunnel stack on Claude Platform, where the feature is in research preview. The failure comes from two facts meeting: the key file has mode `0600`, and the proxy container runs as a non-root user. A successful read in the developer's shell therefore proves nothing about what the container can open. Changing the file mode resolves it:

```bash
chmod 644 data/tls.key
```

The command uses the path `data/tls.key`, while the error reports the path `/data/tls.key`.